**I assumed every teacher in our Claude for Teachers district organization has to get identical access. Can I really not give our curriculum team something different from everyone else?**

You can give them different access. In a Claude for Teachers organization set up by a US K-12 school or district, admins open Organization settings to manage members and assign roles. A role controls three things for the teacher who holds it: which features they can use, which models they can use, and which connectors they can use. Your curriculum team could therefore hold one role while other teachers hold another. Roles are part of the standard Claude Enterprise admin controls that come with the free organization. The members you manage are educators, since student accounts aren't part of Claude for Teachers.